**`max_uses` vs `max_tokens` on the advisor: redundant?**

*Both look like ways to limit the advisor model in the Claude API. Can I set one and skip the other?*

Both are optional, but they measure different things, so one doesn't replace the other. On the advisor tool (beta), where a stronger advisor model guides the executor model that handles the request, `max_uses` caps how many advisor consultations a request can make. `max_tokens` bounds the advisor's total output in each call, counting thinking plus text.

```json
{
  "type": "advisor_20260301",
  "name": "advisor",
  "model": "claude-opus-5-5",
  "max_uses": 4,
  "max_tokens": 1500
}
```

This definition permits four consultations per request, and each consultation may produce up to 1,500 tokens of thinking and text combined. Use `max_uses` to control frequency per request and `max_tokens` to control size per call.